A help desk for a lab-supply store runs on Claude Fable 5.2 through the Claude API. Now and then the model declines a customer's question, and the developer is sketching a wrapper that catches the decline and sends the request to a different model.

Claude Platform offers this on the server side. Setting `fallbacks: "default"` on the Messages API request re-runs requests that `claude-fable-5-2` declines on another model. The `fallbacks` parameter is in beta, and it needs the `server-side-fallback-2026-07-01` beta header. It is offered on the Claude API and on Claude Models on Google Cloud (Anthropic managed), so the help desk's platform qualifies.

The wrapper remains a valid alternative: a custom retry can watch for `stop_reason: "refusal"` and resend the request itself. A deployment on a platform outside those two would use that approach.